After a Claude Enterprise organization deletes an RBAC Group through the Claude API, the call hands back an object describing the deletion, such as this one:

```json
{
  "id": "rbac_group_012rppKaSVsmTo6NqRDXQXNF",
  "rbac_group_id": "rbac_group_012rppKaSVsmTo6NqRDXQXNF",
  "type": "rbac_group_deleted"
}
```

The call is Delete RBAC Group, which the Claude API reference files under its beta section. The name of the object that it returns is `BetaDeletedRBACGroup`.